How little Java does it take to get an opening explained? The secretary of a chess club, who maintains its pairing software, wants the smallest possible test before committing to anything. With the Anthropic Java SDK and JDK 25 or later, the whole Claude API quickstart fits inside `static void main()` in `QuickStart.java`. It creates a client, builds the parameters and sends them.

```java
import com.anthropic.client.okhttp.AnthropicOkHttpClient;
import com.anthropic.models.messages.Message;
import com.anthropic.models.messages.MessageCreateParams;
import com.anthropic.models.messages.Model;

static void main() {
    var client = AnthropicOkHttpClient.fromEnv();

    var params = MessageCreateParams.builder()
        .model(Model.CLAUDE_OPUS_5_6)
        .maxTokens(1000)
        .addUserMessage("Explain the idea behind the Sicilian Defence.")
        .build();

    Message message = client.messages().create(params);
    for (var block : message.content()) {
        block.text().ifPresent(textBlock -> IO.println(textBlock.text()));
    }
}
```

`fromEnv()` supplies the client, the builder sets the model, token limit and user turn, and `create(params)` returns the `Message` that the loop prints. The file belongs in the Java source directory, usually `src/main/java/`.